A freelance bookkeeper, Olu, has a routine in the Claude Agent SDK email agent demo that tags receipts and files them away. Now he also wants the amounts saved for a chart, and he wonders whether that means rewriting the routine.

His routine is a listener, and the undated UI State and Components Specification proposal leaves its TypeScript `ListenerContext` intact. It keeps `archiveEmail`, `starEmail`, `unstarEmail`, `markAsRead` and `markAsUnread`, each taking an `emailId`; `addLabel` and `removeLabel`, which take `emailId` and `label`; and `callAgent` and `notify`. Code like this would stay valid:

```typescript
async function fileReceipt(context: ListenerContext, emailId: string) {
  await context.addLabel(emailId, "Receipts");
  await context.archiveEmail(emailId);
}
```

The single addition is `uiState`, with `get` and `set` for the persistent data that components render. Olu would save his amounts through it. The proposal's implementation checklist is unchecked, so `uiState` is a planned member.